**An event you can't wait for after a dropped connection**

A stream handler in a Claude Agent SDK app may hold off on finishing a message until a certain event turns up. If the connection dropped or the request fell back to non-streaming, one late-message event may never be sent, even though it does come when you interrupt the turn yourself. That event is `message_delta`, and handlers of partial message events shouldn't block on it for a cut message. From Claude Code v2.1.290, `message_stop` is the event that still arrives before the turn ends.